**Prototyping an MCP server before distributing it**

A developer still experimenting with a Model Context Protocol (MCP) server does not have to package it yet. Distribution can come later through MCP Bundles (MCPB), the `.mcpb` archive format that combines a local server and its runtime, and the `mcp-server-dev` agent skills note that upgrade route. The deployment path these skills keep available for the prototyping stage is local stdio.